A nonprofit's operations lead is checking a freshly generated skill that describes her organization's donor data. She wants to know what a finished one should look like, given that the nonprofit has no dashboards at all.

The Customization Notes at the end of the data-context-extractor skill's template, in the data plugin of Anthropic's anthropics/knowledge-work-plugins repository, tell Claude what to do when generating such a skill. Three of the notes concern its final form:

- Fill all placeholders, leaving no `[PLACEHOLDER]` text behind.
- Remove unused sections. The note's own example is: "If they don't have dashboards, remove that section".
- Keep it scannable by using tables and code blocks liberally.

She can review against these directly. A leftover bracket such as `[TABLE_1]` means a placeholder was missed, a dashboards section should not be present, and tables and code blocks should appear throughout.